**Timeline of a Planned Claude Code Session**

This sequence arranges advice from Anthropic's November 25, 2025 CLAUDE.md guide in the order a developer might apply it. CLAUDE.md is the project file that Claude Code loads at the start of every conversation.

**Before the session.** The team writes its workflows into CLAUDE.md. Following the guide's suggestions, visual iteration covers UI changes, test-driven development covers algorithmic work, and explore-plan-code-commit covers features.

**When the first task arrives.** The developer asks Claude to debug authentication. The default workflow raises four questions ahead of any edit: whether the request concerns current state and needs investigation first, whether a detailed plan should precede implementation, what information is still missing, and how effectiveness will be tested.

**Before listed code is touched.** If the fix reaches a location named in the team's workflow instruction, that instruction applies. The guide's template for it tells Claude to consider how the change might affect other named parts, to construct an implementation plan, and to develop a test plan that validates specified functions.

**When the task changes.** Debugging is finished and the next job is a new API endpoint. The developer runs `/clear`, which resets the context window. The accumulated history is removed, while the CLAUDE.md configuration is preserved. Anthropic compares this step to closing one work session and opening another.

**During the second task.** The workflow instructions are still in place after the reset, so the endpoint, being a feature, can proceed through explore, plan, code and commit.